A sales operations manager prepares a monthly review from four places: figures in a workbook, slides in a deck, a written summary in a document, and regional updates in her inbox. She has been copying numbers from one window to another and explaining the background afresh each time she asks Claude for help in a different app.

The Claude add-ins for Microsoft 365 apps are built to carry that background along. Claude for Excel shares context with Claude for PowerPoint, Claude for Word, and Claude for Outlook. A single conversation can therefore span her open workbook, presentation, document, and inbox.

In practice she keeps the workbook, the deck and the document open and treats the review as one conversation across the apps instead of four unrelated ones. Claude for Excel is generally available on Pro, Max, Team, and Enterprise plans.